The relay-mode Project instructions in the TypeScript MCP server quickstart for Claude Managed Agents (anthropics/claude-quickstarts) give the frontend Claude, the one in the chat window, a fixed order of tool calls:

```
First user turn: list_agents (if needed) → create_session → send_message(user text verbatim) → wait_for_idle → return the reply verbatim
Later turns:     send_message → wait_for_idle
```

`wait_for_idle` blocks while the backend agent works and returns a `reply` field. The instructions add: "Do not answer from your own knowledge, and do not paraphrase the backend's reply."